The developer of a code-review tool built on the Claude API distrusts her benchmark but has no method for examining it. So far she has skimmed a few failing outputs and moved on.

An eval health audit gives her a structure. An eval is a scored set of test cases, and the audit groups its checks under five headings, each with a question:

- Task design: are the cases right?
- Harness design: is the scaffolding right?
- Metrics hygiene: are cost and latency measured correctly?
- Grader design: is the scoring right?
- Detecting the change: is there enough signal for the decision she wants to make?

She works through each group against the benchmark's actual code, config and data. Only then does she use its scores to choose a model, prompt or configuration for the reviewer.